**Scenario: Three Changes and Their Version Bumps in Claude for Legal**

The contributing guide for anthropics/claude-for-legal asks for a plugin version bump on any material change: a patch bump for behavior additions, and a minor bump for new skills or new required inputs. Three hypothetical changes show how the rule sorts them. The first two build on the guide's own examples of writing behavior into a skill's SKILL.md file.

**Change one: a design patent branch.** An infringement triage skill follows a utility-patent workflow. It has handled design patent questions only because the plugin's shared "Scaffolding, not blinders" guardrail let the model override that workflow. The guide says the skill should detect the D-prefix itself and route to the ordinary-observer test. A contributor writes that branch into the existing skill. This is added behavior, so it takes a patch bump.

**Change two: a §207(e) checklist.** A skill that computes FLSA (Fair Labor Standards Act) back pay has relied on the model happening to remember §207(e) for the regular-rate formula. Following the guide, the contributor adds a checklist that forces the inclusions, the 0.5× vs. 1.5× posture, the liquidated-damages doubling and the statute-of-limitations (SOL) lookback into every answer. If the skill asks the user for nothing new, this too is a behavior addition and a patch bump. If the edit introduces a new required input, it becomes a minor bump.

**Change three: a new skill.** The contributor adds a skill that the plugin did not have before, with its own `<plugin>/skills/<skill>/SKILL.md`. New skills call for a minor bump.